**"What's still open for the recruiter"**

"What's still open for the recruiter" is the closing request in the Claude Cowork prompt for opening a new role. It has Cowork list open questions separately from the role spec. Undecided items, such as comp bands or location flexibility, stay out of the spec and land on a short list for the live sync with the recruiter.